Under the clinical-trial-protocol skill (anthropics/healthcare repository, Anthropic), protocol Section 10.4 states how long specimens are stored, for example "Specimens stored for up to 15 years" or "indefinitely", and where, at a biorepository or sponsor facility. A participant may withdraw consent for future use at any time, and the specimens are then destroyed upon request. Data already generated from those specimens may be retained. Re-contact for additional studies is allowed if the participant consented to it, and contact information is kept separately from the specimens.